**I maintain an open-source agent library, and my users run Claude through all sorts of providers. What's a safe default model if the library relies on compaction with preserved thinking?**

Default to Claude Opus 5.5, Claude Sonnet 5.5 or Claude Haiku 5.5. Only these three are listed on every platform for the beta feature, which lets thinking blocks in turns kept after an API-written summary stay valid: the Claude API, Claude Models on Google Cloud (Google managed), Microsoft Foundry under both hosting options, Amazon Bedrock and Claude Platform on AWS.

Each of the other six supported models is missing somewhere. Claude Sonnet 5.6, for instance, isn't listed on Amazon Bedrock, and Claude Fable 5.1 isn't listed on Microsoft Foundry (hosted on Azure). Your library must also send the `compact-2026-09-04` beta header.